**Anthropic's sample cleanup prompt for agentic coding**

Anthropic's sample cleanup prompt asks Claude to remove the temporary files it made once a coding task is over. It addresses the tendency of Claude's latest models, including Claude 4.6 and later, to sometimes create scratch files for testing and iteration. The wording is:

```text
If you create any temporary new files, scripts, or helper files for iteration, clean up
these files by removing them at the end of the task.
```

Use it when you prefer to minimize how many new files remain afterward.